**Tier 3 of progressive disclosure: the resources**

Resources are the third tier of progressive disclosure, the three-tier loading strategy in Agent Skills. They are a skill's scripts, references and assets. A resource is loaded when the skill's instructions, the body of its `SKILL.md` file, reference it. The model loads these supporting files individually as needed. Unlike the catalog and instructions tiers, this tier has no typical token figure, since its cost varies.